# Decision Guide: Which Website Fix Comes First

The audit checklist in the seo-ai-visibility skill of Anthropic's Small Business plugin scores each finding on two axes, impact and effort. Impact decides the ranking first.

**Choose the impact level.** A finding is high impact if it blocks discovery entirely or states something false about the business. It is medium impact if it reduces how well a page performs or how accurately the page is understood. It is low impact if it is a real improvement with no urgency.

**Choose the effort level.** Small means one file or one field, done in under an hour. Medium means a page rewrite or a batch of edits. Large means structural work: new pages, a template change or a developer.

**Compare against the usual order.** The checklist says this sequence holds for most small sites:

| Order | Fix | Impact | Effort |
|---|---|---|---|
| 1 | Unblock crawlers that are accidentally disallowed | High | Small |
| 2 | Fix content that only renders in JavaScript | High | Varies |
| 3 | Correct wrong or contradictory facts | High | Small |
| 4 | Add schema.org structured data | High | Small |
| 5 | Publish llms.txt | Medium | Small |
| 6 | Claim and complete business listings | High | Medium |
| 7 | Fix titles and meta descriptions | Medium | Small |
| 8 | Rewrite thin or unanswering content | High | Large |

The list is not a pure sort on impact. Publishing llms.txt, rated medium impact and small effort, sits ahead of completing business listings, which is high impact and medium effort. Rewriting thin content is high impact but comes last, and it is the only item rated large effort.